The `<!-- AGENT: optimizations -->` block sits at the bottom of the HTML page produced by Anthropic's session-report skill for Claude Code. Claude is told to fill it with 1–4 suggestions, each a `<div class="callout">` tied to specific rows of the usage data. The skill's sample suggestion is "`/weekly-status` spawned 7 subagents for 8.1% of total — scope it to fewer parallel agents". Existing sections of the page are not to be restructured.